# Four Views of One Claude Enterprise Deployment

A Claude Enterprise deployment can be examined by access, by tooling, by content, or by audit and spend. Vendors have built integrations for each view on the Claude Compliance API, which sends Claude activity into the security tools that a team already uses.

| View | Integration | What it shows |
|---|---|---|
| Access | Twine Security | Who has access, and their roles, groups, and connectors |
| Tooling | Sun Security | Agents, MCP (Model Context Protocol) servers, skills, and plugins |
| Content | TrendAI | Prompt injection, harmful content, and sensitive-data leakage in chats |
| Audit and spend | Splunk, a Cisco Company | Audit, usage, cost, and spend-limit data |

**Access.** Twine's AI digital employee is named Alex. Besides mapping access, Alex flags risks such as an account that was provisioned outside the identity provider. Remediation goes to a human for approval.

**Tooling.** Sun Security's inventory spans Claude, Claude Code, and Cowork. By enriching activity with context from endpoints, SaaS, cloud, and identity, it surfaces risky agent behavior and exposure of sensitive data.

**Content.** TrendAI gathers and monitors Claude chat activity across the organization automatically. Its findings are correlated with broader security signals through SIEM (security information and event management) and XDR (extended detection and response).

**Audit and spend.** Splunk draws on related Claude APIs in addition to the Compliance API. It provides events normalized to CIM (Splunk's Common Information Model), detections that are ready to use, and dashboards covering security auditing, governance, and usage and spend analytics. A team that wants Claude Enterprise cost figures next to its audit events would start here.